Structurally, `EXAMPLES` is one triple-quoted Python string in Anthropic's Acme Insurance support chatbot for the Claude API. Its sample conversations are plain prompt text, not separate API messages. Each sample opens with a numbered tag, gives the customer's message after `H:` and the assistant's reply after `A:`, and ends with the matching closing tag. The pattern repeats through `<example 5>`. The first sample reads:

```text
<example 1>
H: Hi, do you offer commercial insurance for small businesses?

A: Ah! Unfortunately, we don't offer commercial insurance at this time.
However, we do provide a range of personal insurance products including car insurance and electric car insurance.
Would you like to know more about these offerings?
</example 1>
```